Before moving a subtitle-localization pipeline to a new cloud, its architect wants to know where a refused, half-finished turn can still be passed to another Claude model.

That ability comes from Resumable Messages, enabled with the beta header `resumption-2026-10-08`. It is in beta on every platform that offers it:

| Platform | Restrictions |
| --- | --- |
| Claude API | None listed |
| Claude Platform on AWS | None listed |
| Claude Models on Google Cloud (Anthropic managed) | None listed |
| Claude Models on Google Cloud (Google managed) | None listed |
| Microsoft Foundry | None listed |
| Amazon Bedrock | Not in AWS GovCloud |
| Amazon Bedrock (bedrock-runtime) | InvokeModel only, not Converse; not in AWS GovCloud |

A pipeline that calls bedrock-runtime through Converse has to use InvokeModel to get the handoff.